A teaching assistant named Oskar has been sent an HTML file by a colleague who said it came from the Playground plugin for Claude Code. Before opening it in front of his study group, he wants to know what he will see on screen.

In the Playground plugin, a playground is a self-contained HTML file with three parts. Interactive controls occupy one side. A live preview occupies the other side, showing the effect of the current settings. Along the bottom runs a prompt output with a copy button. Oskar can tell his group to look in those three places: change something with the controls, check the preview beside them, and find the generated prompt underneath, ready to copy with the button.